**A gateway that won't start after a `desktop` block edit**

Adding `inferenceGatewayAutoModeServerChecks` to a `desktop` block keeps the gateway server that ships with Claude Code from starting. Placing the key in a Claude Desktop device's managed profile is no workaround, because it does nothing on devices configured by that server. Those devices keep the default behavior, in which sessions request the provider's Auto mode review, and **Server-side Auto mode checks** can't be switched off for them. This restriction applies to the Claude apps gateway.